Players of a text adventure complain that the narrator sometimes repeats a paragraph. The game streams scenes from `claude-sonnet-5-6`, continues unfinished ones with a token, and prints every piece of text that arrives.

Its stream handler predates the switch to Resumable Messages, a Claude API beta (header `resumption-2026-10-08`) that has response fields, stop reasons and stream events of its own. Three details matter for this game:

- A delta, one streamed piece of a content block, can carry `replayed: true`. Skip it on screen if that output was already shown, but still build the block from every delta.
- The resumption token comes only at the end of a response, so a turn's first request can't be resumed after a dropped connection.
- `end_turn` and `tool_use` stops have their own steps under this feature.

With resumption enabled, its fixes replace those that other features give for the same stop.